**Raw API bodies in our Claude Code events are cut off around 60 KB. How do I get the whole thing?**

Switch delivery modes. With `OTEL_LOG_RAW_API_BODIES=1`, Claude Code emits `api_request_body` and `api_response_body` log events whose `body` attribute holds the JSON-serialized payload, truncated at the content limit (60 KB by default). With `OTEL_LOG_RAW_API_BODIES=file:<dir>`, it writes untruncated bodies to `.request.json` and `.response.json` files under that directory, and the events carry a `body_ref` path instead of the inline body. Ship the directory with a log collector or sidecar rather than through the telemetry stream. The variable works in your shell, user settings or managed settings and is ignored in project and local settings. The bodies can hold the full conversation history, with extended-thinking content always redacted.